A department head at a consulting firm is presenting to partners who think in dollars, not tokens. She has been multiplying token counts by hand to approximate what her team's Claude Desktop use costs under the firm's third-party (Desktop 3P) deployment.

The **Desktop usage** page in the Enterprise Admin Console can do this for her. When the reports for the chosen period include cost estimates, she can switch the page from **Tokens** to **Cost** and read estimated cost in US dollars. One limit catches people: after clicking a member's row to show only that person's usage, the page doesn't show cost. For per-person dollar figures, she clicks **Export** instead, since the CSV file includes any estimated cost for each member who matches the table's search.